Configuration, CRUD operations (create, read, update, delete) and obvious implementations count as boilerplate for Claude to handle directly, while algorithm choices, design patterns and data structures count as code that the user should write. Drawing this line between the two kinds of code is a listed feature of Learning Output Style, the learning-mode plugin for Claude Code.